Configuring @Claude for one part of Slack means binding an overlay of agent settings to that particular surface. If the overlay covers all the channels in a single Slack workspace, it is a workspace agent scope. If it covers one channel and no other, it is a channel agent scope. The general term for both, used in the `config-guide` skill of Anthropic's claude-tag-troubleshoot plugin, is agent scope.